**November 20, 2026, and the Enterprise and Team defaults**

November 20, 2026 was the date Anthropic set for Claude Data to switch on by default for Enterprise plans, where Claude Whiteboards and Claude Sheets start out off. Team plans differ, with each of the three products enabled by default. An admin who wants a different setup for Whiteboards, Sheets, or Data can adjust it at any time under Organization settings > Artifacts.